**Q: I'm a solo dev with very little to spend on benchmarking my Claude app for speed. Can I save by not re-running my current setup every time?**

Keep it in. In a measured latency search, where many changes are compared on an eval, your current setup is the baseline. It runs interleaved with the candidates over the same tasks in every pass, and that side-by-side baseline is never dropped.

Find the savings in two other places. Begin with whatever lowers the cost of later runs: where input tokens dominate what a run costs, that means caching. If the plan still doesn't fit, shrink the slice of tasks that each pass covers.